An HVAC contractor gets a request for five rooftop units, one on a lower roof that is harder to reach. He wants to see how a quoted total was reached before he signs it.

The proposal-builder skill in Anthropic's small-business plugin tells Claude to build from a comparable past job, adjust for the difference, and state the arithmetic. Its pricing method shows this example:

```
Comparable: Fairmount Commercial, Mar 2026 — 4 rooftop units, same scope.
            USD 14,200 total, USD 3,550 per unit.

This job:   5 units, one on a lower roof with harder access.
            5 x USD 3,550 = USD 17,750
            + USD 900 access allowance for the lower roof unit
            = USD 18,650
```

The per-unit price comes from the earlier job, is multiplied by the new quantity, and gets an allowance for the harder access. The purpose is that the owner reads it and either agrees or adjusts one number.